CMEK key deletion is irreversible in its effect on data. Customer-managed encryption keys (CMEK) is the feature in which a customer creates a key in its own AWS KMS, Google Cloud KMS, or Azure Key Vault and Anthropic uses it to encrypt certain data at rest that Claude stores. If that key is deleted, Anthropic can't recover the data it protects, and the loss is permanent.